Testers of a wedding seating planner file two complaints about its streamed reasoning pane. Text trickles in, then a whole paragraph lands at once. On other runs the pane collapses early with a "nothing to show" label, although words were still on the way.

Both come from normal Claude API streaming of thinking blocks, whose text arrives in `thinking_delta` events. The stream processes content in batches, so large chunks can show up between smaller ones. The collapse is the app's own bug: it treats the first blank event as proof of an empty block. An empty `thinking_delta` can arrive in a block that also carries text:

```sse
data: {"type":"content_block_delta","index":0,"delta":{"type":"thinking_delta","thinking":""}}
```

The pane should append every delta regardless of size and decide whether a block was empty only after its `content_block_stop` event.